While reading about a cosmetics company's question-answering tool, a database administrator asks two practical things: where do the answers come from, and does the tool know who is asking? L'Oréal's conversational analytics system, in which Claude orchestrates specialized agents to turn employees' questions into insights and visualizations, addresses both. It queries L'Oréal's Beauty Tech Data Platform in natural language, and it does so while managing user identity and access controls. This matches what L'Oréal needed when it began with generative AI in 2023: spreading AI capabilities across its global workforce while maintaining security and governance, and letting employees reach data without technical expertise. The Claude Platform case study on L'Oréal states these points without detailing how the controls are implemented.